**Q: People keep mentioning CLAUDE.md. What is it, and what do we need before we can set one up?**

Anthropic's AI-native SDLC playbook (August 21, 2026) describes CLAUDE.md as a file that gives Claude the context a new joiner would need: conventions, commands, architecture, and the mistakes the team sees most often. Knowledge that used to sit in people's heads and on wikis moves into this file, which the agent reads at the start of every session. The whole team maintains it and iterates on it whenever a mistake is made.

The playbook lists no prerequisites. The infrastructure is a repo, Claude Code installed, and one engineer who knows the codebase well.